# Worked example: two releases of a plugin in Anthropic's directory

A team keeps a plugin in the folder `plugins/release-notes` of a public GitHub repository that also holds its application code. It wants the plugin listed in Anthropic's directory, where people can add it from claude.ai.

**Submission.** No dedicated repository is needed. In the developer portal at claude.ai/directory/manage, the team enters `plugins/release-notes` as the plugin path and tracks the branch `main`. The directory reads and scans that folder and nothing else in the repository.

**First release.** The version passes every check, yet it isn't live, because a passing version still has to be published. A developer selects **Publish** on the plugin's page. The **Auto-publish** row on the **Overview** tab reads **The reviewer publishes only the first version**, so a reviewer publishes it. Had Anthropic applied **You publish the first version**, selecting **Publish** would have made it live.

**Faster checks.** The directory looks for new commits on a schedule. The team selects **Set up** under **Updates** on the **Settings** tab to add the GitHub push webhook, so a push also triggers a check. **Check for new commits** on the plugin's page remains available for an immediate check.

**Second release.** The team's `plugin.json` sets `version`, so the team raises it, as it must with every release:

```diff
-  "version": "1.0.0",
+  "version": "1.1.0",
```

The change merges to `main`, and the directory picks up the commit and checks it. It passes and goes live by itself, because auto-publish is on and the plugin isn't waiting for a reviewer. A submission that followed a tag instead of a branch would be released by changing the tracked tag.